A logistics company uses Claude Platform on AWS, and its platform engineer has AWS credentials in his shell. He has a sample command for saving a text document to a memory store, but it targets `api.anthropic.com` with a bearer key.

On Claude Platform on AWS, the beta Create a Memory request keeps the same body and the same `anthropic-version` and `anthropic-beta` headers, while the host and authentication change. The request goes to a regional `aws-external-anthropic` host, curl signs it through `--aws-sigv4` and `--user`, and two headers carry the session token and workspace ID:

```bash
curl https://aws-external-anthropic.$AWS_REGION.api.aws/v1/memory_stores/$MEMORY_STORE_ID/memories \
    -H 'Content-Type: application/json' \
    -H 'anthropic-version: 2026-10-21' \
    -H 'anthropic-beta: agent-memory-2026-07-22' \
    --aws-sigv4 "aws:amz:$AWS_REGION:aws-external-anthropic" \
    --user "$AWS_ACCESS_KEY_ID:$AWS_SECRET_ACCESS_KEY" \
    -H "x-amz-security-token: $AWS_SESSION_TOKEN" \
    -H "anthropic-workspace-id: $ANTHROPIC_AWS_WORKSPACE_ID" \
    -d '{"content": "content", "path": "/P"}'
```

`$MEMORY_STORE_ID` is the `memstore_...` ID of the store receiving the new memory.